"Highlight what matters, skip noise" describes the aim for a summary that spans seven days of chat, email, document and task activity. Significance takes priority over completeness in that case, which means minor activity can be left out. The guidance is stated for weekly digests, triggered by the `--weekly` flag, and it comes from the digest skill that Anthropic's Enterprise Search plugin provides for Claude.